**A setting that takes a string**

Oleg, a contractor working on a client's restricted workstation, was asked to stop Claude Code from registering its own link type with the operating system. He is about to type `true` after the key name, out of habit from other switches.

The setting is `disableDeepLinkRegistration`, and its type is the string `"disable"` instead of a Boolean:

```json
{
  "disableDeepLinkRegistration": "disable"
}
```

Oleg can place it in any Claude Code settings file: `~/.claude/settings.json` (user), `.claude/settings.json` (project), `.claude/settings.local.json` (local), or the managed settings an organization deploys. The key is unset by default, so Claude Code registers the `claude-cli://` protocol handler. That handler serves deep links, through which external tools open a Claude Code session with a pre-filled prompt.